**Q: I've been doing this a while and default to the full-size Claude model for everything. Does it make sense to use it just to produce test inputs for a prompt eval?**

Claude Academy's "Building with the Claude API" course recommends otherwise. It describes generating test data as a perfect opportunity to use a faster model like Haiku instead of the full Claude model.

The recommendation applies to the step that creates the evaluation dataset, which is the list of inputs later fed into the prompt being tested. In the course's example, that step asks for three JSON objects, each describing a small AWS-related task that calls for Python, JSON or a regex. In the course's Python code, the choice is made through the `model` value passed to `client.messages.create`.